Both Claude Opus 5.6 and Claude Sonnet 5.6 have the 1M context window, 128K max output and always-on adaptive thinking of Claude Mythos 5. Their base prices per million tokens (input / output) are $4 / $20 for Opus 5.6 and $2 / $10 for Sonnet 5.6. On the Claude API their effort parameter defaults to `medium`, where Claude Mythos 5 defaults to `high`. Each has a reliable knowledge cutoff of Oct 2026.